**Q: What does the k12-lesson-differentiation skill treat as bad scaffolding in science?**

Rule R4 in the science reference of Anthropic's `k12-lesson-differentiation` skill lists six failure modes to avoid for below-level students:

1. Pre-telling the explanation before students investigate.
2. Removing the investigation, such as handing these students a reading or video while others investigate.
3. Simplifying the phenomenon, since all tiers observe the same one.
4. Keyword strategies, for example "Look for the word 'heat' — that means energy transfer."
5. Support stations that reveal the answer.
6. Literacy-only scaffolding used as a substitute for scaffolding of science practice.